A reporting day in Claude Code usage analytics begins at midnight UTC, not at midnight in a team's local time zone. A date written as `2025-09-08` stands for UTC midnight on that day, and the matching record shows it as a UTC timestamp:

```json
"date": "2025-09-08T00:00:00Z"
```

The Claude Code Analytics API uses UTC for every date, and callers select the day by passing a YYYY-MM-DD value in `starting_at`.